"What's the weather in SF and NYC, and what time is it there?" asks for two kinds of data about two cities, so it should trigger multiple tool calls in one Claude API response. This Python SDK test of parallel tool use needs `ANTHROPIC_API_KEY` in the environment, sends the question to `claude-opus-5-6` with `max_tokens=1024`, and supplies the tools `get_time` and `get_weather`.

```python
client = Anthropic()

response = client.messages.create(
    model="claude-opus-5-6",
    max_tokens=1024,
    messages=[
        {
            "role": "user",
            "content": "What's the weather in SF and NYC, and what time is it there?",
        }
    ],
    tools=[
        {
            "name": "get_weather",
            "description": "Get the current weather in a given location",
            "input_schema": {
                "type": "object",
                "properties": {"location": {"type": "string"}},
                "required": ["location"],
            },
        },
        {
            "name": "get_time",
            "description": "Get the current time in a given timezone",
            "input_schema": {
                "type": "object",
                "properties": {"timezone": {"type": "string"}},
                "required": ["timezone"],
            },
        },
    ],
)
```